# Invalid allowlists in Claude Code managed settings

Managed settings are the settings an organization deploys to every developer's machine, and Claude Code applies them above the other settings levels. Several managed keys hold lists of what is permitted. When such a key is present but its value is invalid, Claude Code treats the list as empty until an administrator fixes it, and the practical effect depends on what the list governs.

With `allowedMcpServers`, no MCP server that a user adds is admitted. Servers the organization delivers through `managedMcpServers` still load, and servers in `managed-mcp.json` load under the rules for servers that skip the allowlist check.

The consequence for `allowedProviders` is more severe. Every API provider is refused, so Claude Code doesn't start on that machine.

An invalid `availableModels` leaves only the Default model available. Its companion key, `availableModelsMatch`, is treated as `exact` while its value is invalid.

For `allowedChannelPlugins`, no channel plugin passed to `--channels` is admitted. This fallback needs Claude Code v2.1.267 or later; older versions drop the whole key when its value or any entry is invalid.

Two organization keys behave in a similar way. An invalid `allowedAdminConsoleOrgUUIDs` counts as an empty list, and an invalid `forceLoginOrgUUID` means no organization is permitted to log in.

A single bad entry inside an otherwise valid list is a smaller problem. Claude Code strips an invalid entry from `allowedMcpServers` and enforces the valid subset, and v2.1.267 or later does the same for `allowedChannelPlugins`. It strips a non-string entry from `availableModels`. In `allowedProviders`, an entry that isn't a known provider name is dropped and reported while the remaining entries are enforced.